**Moving from cloud to our own workers: what replaces the vaulted env var?**

*Our Claude Managed Agents setup used an `environment_variable` vault credential for an internal API in a `cloud` environment. We're switching to `self_hosted` and figured the credential would carry over.*

It won't, because `environment_variable` vault credentials are not yet supported on self-hosted sandboxes. Register a custom tool for that API instead. A custom tool is one your application runs rather than Anthropic, so your orchestrator, which already holds the credential, makes the call and hands the result back to the agent. The secret stays out of the sandbox.

Use the same approach in any other case where vault credentials don't fit. Don't fall back on putting the key in the system prompt or a user message, since it would persist in the session's event history.